**I already have Zod schemas in my TypeScript app. Can Claude return JSON that fits one of them?**

Yes. Claude's structured outputs feature includes JSON outputs, which make the response follow a schema that you supply. In the TypeScript SDK, import `zodOutputFormat` from `@anthropic-ai/sdk/helpers/zod`, wrap your Zod schema in it, and pass the result to `client.messages.parse()` as the `format` inside `output_config`.

```typescript
import { z } from "zod";
import { zodOutputFormat } from "@anthropic-ai/sdk/helpers/zod";

const ContactInfoSchema = z.object({
  name: z.string(),
  email: z.string()
});

const client = new Anthropic();

const response = await client.messages.parse({
  model: "claude-opus-5-6",
  max_tokens: 1024,
  messages: [
    { role: "user", content: "Extract the contact: John Smith (john@example.com)" }
  ],
  output_config: { format: zodOutputFormat(ContactInfoSchema) }
});

console.log(response.parsed_output);
```

The example uses `claude-opus-5-6`, one of the models that support structured outputs.